A procurement lead at a software company has already committed spending to Anthropic, and now the data team needs more capacity from another vendor. He asks whether anyone has used such a commitment for that. Two companies did, according to an article dated Sep 23, 2026 on Anthropic's Claude enterprise announcements page. Power Digital and ThoughtSpot expanded their Snowflake capacity using their existing Anthropic commitment. The same article reported that CodeRabbit expanded its Vercel plan through Claude Marketplace. Its title is "How CodeRabbit, Power Digital, and ThoughtSpot scale with Snowflake and Vercel on Claude Marketplace". In his note to finance, the pairings should stay straight: CodeRabbit goes with Vercel, while Power Digital and ThoughtSpot go with Snowflake.